**Handoff memo: the telemetry provisioning script**

You now own the script that manages telemetry destinations for our Claude Platform on AWS organization. A destination is where workspace telemetry gets exported. Here is what each step calls and which `aws-external-anthropic` IAM action it needs. Paths are relative to `/v1/organizations/telemetry_destinations`.

1. **Inventory.** `GET` on the base path needs `ListAccountTelemetryDestinations`. Fetching one destination with `GET /{id}` needs `GetAccountTelemetryDestination`.
2. **Create or edit.** `POST` on the base path needs `CreateAccountTelemetryDestination`, and `POST /{id}` needs `UpdateAccountTelemetryDestination`.
3. **Test.** `POST /{id}/test` needs `TestAccountTelemetryDestination`.
4. **Membership.** `GET /{id}/workspaces` needs `ListAccountTelemetryDestinationWorkspaces`. `POST /{id}/workspaces/{workspace_id}` needs `AddTelemetryDestinationWorkspace`, and `DELETE` on that path needs `RemoveTelemetryDestinationWorkspace`.
5. **Teardown.** `DELETE /{id}` needs `DeleteAccountTelemetryDestination`.

Step 2 is the one to guard. A single destination can export telemetry from every workspace in the organization, in every region. Before letting another principal hold the create or update action, decide whether you trust it with all of that telemetry.

In step 4, the add and remove actions apply to the workspace in the route, and they function only on destinations whose **Workspaces** option is **Selected**. The listing action in that step is account-scoped, like every action above with `Account` in its name, and is granted with `Resource: "*"`.

When you trace the script in CloudTrail, look under Management events, the class for control-plane operations. Telemetry destination actions are classified there, together with workspace, external key, compliance, rate limit increase request, vault, and webhook actions.